**`break` works at any tool runner iteration**

`break`, the ordinary loop statement, is a valid way out of the tool runner, the beta helper in Anthropic's SDKs that runs the tools Claude requests and yields Claude's messages. It can be used on any iteration, even when Claude is still asking for tools. In this Java example, `runner` is a `BetaToolRunner`, and the loop leaves after the third message:

```java
int seen = 0;
for (BetaMessage message : runner) {
    IO.println(message);
    seen++;
    if (seen == 3) {
        break;
    }
}
```